Suppose a platform has two customers approved for Enterprise Frontier Safeguards (EFS) on Claude Platform. For the first, the platform holds the bucket. The second holds a bucket of their own. Their Claude API requests take different paths even though both use EFS. Traffic for the first customer is sent through the workspace with EFS on, and traffic for the second is sent through that customer's linked workspace. Who holds the bucket decides the path.